Scattered notes, old chat threads and a history of team disagreements surround the migration plan that a database administrator needs to write, and he doesn't know how to sort it all for Claude. Anthropic's doc-coauthoring skill, in the anthropics/skills repository, has Claude advise him not to worry about organizing it.

Once the initial questions are answered, the skill tells Claude to encourage an "info dump" of all the context he has. It requests background on the project or problem, related team discussions or shared documents, why alternative solutions aren't being used, organizational context (team dynamics, past incidents, politics), timeline pressures or constraints, technical architecture or dependencies, and stakeholder concerns. He can deliver it as stream-of-consciousness, point to team channels or threads to read, or link to shared documents.